`APIConnectionTimeoutError` is thrown by the Anthropic TypeScript SDK when the last attempt of a request times out. It is a subclass of `APIConnectionError`. With default settings it does not appear at the first timeout: when an attempt exceeds the `timeout` option, which is the per-attempt limit in milliseconds, the SDK first retries the request, twice by default.